**Q: Building a terminal view of a Claude Managed Agents run in PHP: replies, tools, errors. One common field to print, or does it vary?**

It varies by event type in the Anthropic PHP SDK's beta session stream. An `agent.message` holds `$event->content`, a list of blocks, and you read `$block->text` only when `$block->type === 'text'`. An `agent.tool_use` event puts the tool's name in `$event->name`. For `session.error`, use the nullsafe `$event->error?->message` and supply a fallback such as `'unknown'`.

```php
foreach ($stream as $event) {
    match ($event->type) {
        'agent.message' => array_walk(
            $event->content,
            static fn($block) => $block->type === 'text' ? print($block->text) : null,
        ),
        'agent.tool_use' => print("\n[Using tool: {$event->name}]\n"),
        'session.error' => printf("\n[Error: %s]", $event->error?->message ?? 'unknown'),
        default => null,
    };
    // approval handling and exit checks go here
}
```